A startup founder with limited GPU hours asks whether every designed binder needs the slowest tests, such as simulations and cross-reactivity screens. Under the binder-gauntlet skill in Anthropic's anthropics/life-sciences repository, it does not: the expensive checks are reserved for leads before the final pick. There are four of them. A6 is the full paralog/ortholog/decoy panel, A7 covers binding-dead mutants, A9 is the full-length-target refolds, and A10 is any MD (molecular dynamics). The cheap checks, such as sequence liabilities and charge patches, run on the shortlist every round and take minutes. The skill's budget note shows the scale of the heavier work: running A6–A9 on 10 leads roughly doubles the approximately 180 complex predictions that re-predicting 30 designs with 2 predictors and 3 seeds requires.